**What's the cheapest way to sanity-check every case in a big eval dataset before I run it against Claude?**

Write a short script that loads every case and reports on the whole set. This is Tier 1 of a three-tier case-set audit, the programmatic tier. Have it report:

- exact-duplicate and near-duplicate rate
- label or category balance
- prompt-length and expected-answer-length distributions
- schema validity and missing-field counts
- obviously malformed rows

Such a script is cheap and exhaustive. It catches skew, duplicates, truncation and broken rows regardless of how large the set is. The other two tiers, a close read of a sample and a per-case LLM auditor, examine individual cases in more depth.